People who want to create ads on X, manage them and report on them without leaving Claude can look to a plugin in the Claude marketplace built for that work. X Ads, which are also called Twitter Ads, are its subject, and its listing covers all three tasks: creation, management and reporting. The plugin comes from Markifact and is listed as X Ads by Markifact.